# Code review: moving a TypeScript agent to the SDK message thread helper

*The change replaces hand-built requests for Claude API message threads (beta; the server keeps the conversation so later turns send only new messages) with the SDK thread helper.*

**Remove the manual header and trimming.** The patch still sets `message-threads-2026-08-12` and deletes `system` and `tools` from follow-up requests. The helper adds that beta header to each request that uses the thread, creates the thread on turn one, and afterward sends only new messages without `system` and `tools`.

**Error handling was deleted too eagerly.** The description claims the helper absorbs all thread errors. Two codes still reach our code: `thread_fingerprint_mismatch` and `thread_unsupported_request`. For the second, we can have the helper proceed without `thread` by creating it with `unsupportedRequestBehavior` set to `continue_unthreaded`. For teams porting this to other SDKs:

| Language | Option | Value |
| --- | --- | --- |
| Python | `unsupported_request_behavior` | `continue_unthreaded` |
| TypeScript, PHP | `unsupportedRequestBehavior` | `continue_unthreaded` |
| Java | `unsupportedRequestBehavior` | `CONTINUE_UNTHREADED` |
| Ruby | `unsupported_request_behavior` | `:continue_unthreaded` |
| C# | `UnsupportedRequestBehavior` | `ContinueUnthreaded` |
| Go | `UnsupportedRequestBehavior` | `BetaMessageThreadUnsupportedRequestBehaviorContinueUnthreaded` |

**That setting has a second effect.** A replay is a new create request with the full conversation. If the first continue request after one returns `thread_not_found` again, the API might be unable to store the conversation, and the setting makes the helper give up on `thread`. Leaving it unset means a replay on every turn.

**The tool runner comment is wrong.** It says the batch job runs without a thread. The beta tool runner uses a thread by default, and a runner that creates its own thread defaults to `continue_unthreaded`. To opt out, create it as `toolRunner({ ..., thread: false })`; the Python form is `tool_runner(..., thread=False)`.